**Why is the `attributionProject` in my repo's settings ignored by `claude -p`?**

*We committed the key to `.claude/settings.json` so usage from this repo is grouped under our claude.ai Project. On a fresh checkout, our scripted runs don't seem to use it.*

Folder trust is the first thing to check. Claude Code takes `attributionProject` from a repository's own settings files only when you trust the repository's folder, or trust a folder higher up whose trust extends to it.

For `claude -p` and SDK runs, that trust has to exist beforehand, either on the folder itself or through one above it. Without it, those runs don't read the key from the repository's files. Establish trust first, then run your scripts. The key also requires Claude Code v2.1.305 or later, and Project reporting requires a Claude Enterprise organization eligible for Project tags.